**What the 128K max output figure covers**

Claude Haiku 5.5's listed max output of 128K tokens is the limit for the synchronous Messages API. The Message Batches API allows up to 300K output tokens as a beta capability, and it requires the `output-300k-2026-03-24` beta header. That header also enables 300k batch output on Claude Opus 5.5, Claude Opus 5, Claude Opus 4.8, Claude Opus 4.7, Claude Opus 4.6, Claude Sonnet 5.5, Claude Sonnet 5, and Claude Sonnet 4.6.